A veterinary-clinic scheduling product runs on the Claude API, and its founder has heard from Anthropic that clinic groups must ask Anthropic themselves if they want their data not retained. She had assumed she could flip a setting for each group the same afternoon.

Claude Platform has a path for exactly this instruction: end customers, meaning the vendor's own customers, apply directly to Anthropic for zero data retention (ZDR) on Covered Models. The vendor's part is to send each end customer an enrollment link, wait for Anthropic's decision, and move that customer's traffic only after approval. Anthropic reviews every application, and a review can take several weeks, so a same-day switch isn't something she can promise. The path applies to vendors that Anthropic told to work this way. A vendor that checks and marks end customers itself follows a different route.